A developer at a game studio is writing a Model Context Protocol (MCP) server that tidies asset folders. Partway through a job it needs three things: the client's list of roots, a short model-written summary, and a yes or no from the artist. His draft sends each one to the client as a separate outgoing message.

Under the MCP 2026-07-28 specification, that design is not allowed. Servers MUST send server-to-client requests such as `roots/list`, `sampling/createMessage` or `elicitation/create` through the Multi Round-Trip Requests (MRTR) pattern. The server replies to the client's pending request with an `InputRequiredResult` whose `inputRequests` map holds what it needs, and the client retries with the answers. This reply is permitted only on `prompts/get`, `resources/read` and `tools/call`, so his folder cleanup should run as one of those, for example a `tools/call`.